On the morning of October 8, 2026, a graduate student named Anjali, a Claude Max subscriber, went looking for the new monthly balance she had read about the day before. She wanted it for a literature-sorting agent she was building, but she saw nothing yet and wondered whether she had been left out.

A short wait was consistent with what Anthropic had said. Its October 7, 2026 changelog entry on monthly API credits for the Max, Ultra, and Team plans stated: "The credits reach accounts over a few days." These credits, which are for running one's own apps and agents on the Claude Platform, were therefore not promised to every account on the day of the announcement. Anjali also had a step of her own to take: on Max, the credits are claimed by linking a Claude Console organization in Settings > Billing.